**Three layouts for plugin settings in Organization settings**

Organization settings in a Claude Team or Enterprise organization shows plugin settings in one of three layouts. The first is a Plugins & skills page with tabs such as Inventory, Marketplaces, Requests and Policy. The second is a Library group with separate pages such as Plugins, Marketplaces, Requests and Policy; its Plugins page lists what the Inventory tab lists. The third is an earlier layout with a Skills page beside Plugins and Marketplaces pages, and its pages and controls can differ from those in the other two.